A `DelegateExtension` in Anthropic's anthropics/commerce-agents repository is a second model call with narrow inputs and a single output. Its inputs are a brief and the handles in `DelegationContext`; it is never given the conversation or the executor, the component that every tool call runs through. Its output is one result, validated against `result_model`. Three actions are closed to it: writing, presenting, and calling another delegate.